RBAC Roles in a Claude Enterprise organization restrict only those members whose organization role is `managed`. For a `managed` member, a grant from any one RBAC Role they hold is enough to let them use a Connector. The Connector's `enabled` switch and its `tool_policies` keep applying on top of that grant. The beta Connectors API's List Connector RBAC Roles endpoint shows what each role grants for a given Connector.